**Showing progress during a slow call over HTTP**

Ravi's Model Context Protocol (MCP) server renders large reports over HTTP. Users stare at a spinner for a long time, so he built a second endpoint that clients poll for status.

SEP-2575 ("Make MCP Stateless", created 2025-06-18) lets the response itself carry updates. For HTTP, any request's response MAY be delivered as an SSE (server-sent events) stream instead of a single JSON object, marked with:

```
Content-Type: text/event-stream
```

Only notifications flow as independent messages on this stream, such as `notifications/progress` and `notifications/message`, and the final result follows them. Ravi can send progress notifications while rendering and finish with the result. Log notifications are allowed only when the request set `io.modelcontextprotocol/logLevel`. Server-to-client interactions like sampling or elicitation are not sent on the stream as independent requests.

SEP-2575 is Final and historical, so Ravi checks the current MCP specification for later changes.